**400 on `user.tool_confirmation`, payload looks valid.** To be safe, my handler confirms every tool-use event that it sees in a Claude Managed Agents session. Some of those requests fail. Why?

Confirming everything is the cause. The Claude Managed Agents API (beta) accepts a `user.tool_confirmation` only for an event whose `evaluated_permission`, the outcome of the call's permission check, is `ask`. A confirmation aimed at an event marked `allow` or `deny` gets a 400 error.

Calls that the server denied under the `auto` policy fall in that rejected group. With `auto`, the server evaluates each call itself, and your client cannot override its denial by sending `"result": "allow"`. Filter on `evaluated_permission` before replying. If a person should decide on a tool's calls, configure `always_ask` for that tool.